A data analyst is freeing disk space on her laptop and comes across firmware files left from the day she set up a Cardputer-Adv. She would like to delete them but doesn't want to break her next device setup.

Those files are the firmware cache of the m5-onboard skill, part of the cwc-makers plugin. The skill stores downloaded firmware at `~/.cache/m5-onboard/` (or `$XDG_CACHE_HOME/m5-onboard/`), and it creates that directory at mode 0700 if it is missing.

Each cached file is MD5-verified when it is written and verified again on a cache hit, meaning whenever a later run finds the file already there. Clearing the cache is safe according to the skill: the next run re-downloads the firmware. She can remove the directory's contents, at the cost of one more download the next time she flashes a board.